Claude Sonnet 5.5 has these core capabilities:

| Capability | Value |
| :---- | :---- |
| Context window | 1M tokens |
| Max output (synchronous Messages API) | 128K tokens |
| Input | Text and images |
| Output | Text |
| Reliable knowledge cutoff | June 2026 |
| Training data cutoff | June 2026 |

The reliable knowledge cutoff is the date through which a model's knowledge is most extensive and reliable. For Claude Sonnet 5.5 it falls in the same month as the training data cutoff.